Before approving a trial of the computer-use-best-practices project in Anthropic's claude-quickstarts repository, a systems administrator named Omar wants to read the code that lets the agent edit files, run commands and launch programs.

He finds three files in `computer_use/tools/`. `editor.py` offers view, create, str_replace and insert operations in the scratch directory. `shell.py` provides sandboxed bash and python with a cap on output. `open_app.py` runs `open -a ...` to open applications. The sandbox for bash and python uses `sandbox-exec`, which is Mac-specific, and its profile is `sandbox/default.sb`.

Omar should weigh the project's own warning too. The agent has full control of mouse, keyboard and screen, with no safeguards against deleting or overwriting important data or operating any application, and the project says to run it inside a disposable macOS VM.